**Do you need Google Cloud support before patching `storedVersions`?**

The question arises for self-hosted Claude Managed Agents on a GKE cluster that got to 1.37.2-gke.1325000 while its move from the `v1alpha1` Agent Sandbox API to `v1beta1` was incomplete. Begin with what the cluster lists:

```bash
kubectl api-versions | grep agents.x-k8s.io
```

When both versions appear, the fix is step 5 of the move, which records `v1beta1` as the only stored version. Running it could make every object of a type unreadable, so recall how step 4 went. Step 4 is the cluster-wide loop that patches each Agent Sandbox object until every line ends in `patched (no change)`.

- **It patched every object on 1.36.3-gke.1767000 or a later 1.36 version:** proceed.
- **Anything else:** ask Google Cloud support first.

Once cleared, run these once for the cluster:

```bash
kubectl patch crd sandboxes.agents.x-k8s.io --subresource=status \
  --type=merge -p '{"status":{"storedVersions":["v1beta1"]}}'
kubectl patch crd sandboxclaims.extensions.agents.x-k8s.io --subresource=status \
  --type=merge -p '{"status":{"storedVersions":["v1beta1"]}}'
kubectl patch crd sandboxtemplates.extensions.agents.x-k8s.io --subresource=status \
  --type=merge -p '{"status":{"storedVersions":["v1beta1"]}}'
kubectl patch crd sandboxwarmpools.extensions.agents.x-k8s.io --subresource=status \
  --type=merge -p '{"status":{"storedVersions":["v1beta1"]}}'
```

Keep listing the API versions until only `v1beta1` shows, and then continue with the fix for a `v1beta1`-only cluster.

Recovery closes with the migration check, whichever path you took. Confirm that a new session can run a command, and that an older one can as well. Confirm that neither version check reports `v1alpha1`. Leave any maintenance exclusion in force until all of those results are in.